**Requested model versus the model that ran**

Comparing the model a request asked for with the model that ran it takes two OpenTelemetry attributes from the Claude API: `gen_ai.request.model` for the first and `gen_ai.response.model` for the second. The second is set only for Messages API requests, so Managed Agents sessions lack it. Filtering on `gen_ai.operation.name` equal to `chat` misses model runs placed directly under an API request's span, since the request span holds that attribute instead. These rules belong to the `anthropic.model_request` span.